When a landscaping contractor's crew leads correct a chat's cost code, the job-costing app sometimes keeps showing the old one. The app re-reads only chats whose `updated_at` has advanced.

A tag change might not alter `updated_at`, so an incremental export from the Compliance API for Claude Enterprise can miss it. The signal to follow is the `claude_chat_tags_updated` activity in the Activity Feed.

The activity is deliberately narrow in content: it lists the IDs of the tag keys that changed, which carry the `tkey_` prefix, and never a key's text or a value. Current values come from the `tags` object in List chats or Get chat messages. Moving a chat into or out of a project doesn't record the activity, even though such a move can switch `tags` between the chat's own tags and `{}`, so the app can't rely on it for those moves.